The Smartsheet MCP Connector, which lets people work with their Smartsheet data from a Claude conversation, found an unplanned use within days of its early access launch. Smartsheet's corporate social responsibility team used it to evaluate 3,200+ nonprofit applications in under an hour. The Smartsheet case study describes this as a use case that nobody had planned for and that surfaced on its own.